**What should my chat UI do when a user sends `/clear`?**

*Using `query()` from the TypeScript Agent SDK. Does `/clear` end the session, and how do I know to wipe the screen?*

The session keeps going, but its conversation is replaced. You learn about this through `SDKConversationResetMessage`, whose `type` is `"conversation_reset"`. Within a `query()` call, `/clear` and its aliases are the only things that produce this message. Do two things on receiving it: mount an empty transcript under the `new_conversation_id` it carries, and discard any session title you cached.

```typescript
if (message.type === "conversation_reset") {
  transcripts.set(message.new_conversation_id, []);
  cachedTitle = undefined;
}
```

Here `transcripts` and `cachedTitle` stand for your application's own state.